Public scores for a newly released model reveal little about how it handles a particular scientist's tasks, and releases are frequent. A repeatable test made from the tasks you care about answers the question within minutes, and your response to an improvement is settled ahead of time. Building such a personal benchmark is taught in "Set benchmarks for the progress that matters to you," part of AI Fluency for Scientists (beta) on Claude Academy.